**Briefing: the tools and data behind D&B Finance Analytics**

**What is provided.** The Claude marketplace listing for D&B Finance Analytics, a product for commercial credit and portfolio risk work, names five tools:

```
fa_search_tool
get_company_ownership_tree
get_company_report
list_folders
manage_folder
```

Two of the names refer to a company (`get_company_ownership_tree` and `get_company_report`), two refer to folders (`list_folders` and `manage_folder`), and the remaining one is `fa_search_tool`.

**Ownership questions.** One use the listing shows is analyzing ownership and corporate linkage. A user asks Claude, "Show the ownership structure and related entities for [Company Name]."

**Portfolio actions.** The product goes beyond answering questions. From Claude, a user can request changes to a portfolio, and the listing's example asks for a new folder to be created, a company to be moved into it, and an Alert Profile to be assigned to the folder.

**What it rests on.** D&B Finance Analytics is powered by the D&B Commercial Graph™ and anchored by the D‑U‑N‑S® Number, described in the listing as the global standard. The listing's claim is that the product, so anchored and powered, helps organizations reduce ambiguity, improve consistency and make commercial credit decisions at scale with more confidence.

**Condition of use.** A D&B Finance Analytics license is required.